**Q: Is `xhigh` on Claude Opus 5.5 a small step up in price from `high`? I figured the effort levels were evenly spaced.**

They weren't evenly spaced in Anthropic's measurements. Effort is the setting that trades cost for intelligence. On the internal 370-task agentic-coding benchmark, run September 19 to 20, 2026, Claude Opus 5.5 alone produced these results:

| Effort | Attempts solved | Cost per attempt (USD) | Attempts per task |
| --- | --- | --- | --- |
| `low` | 74.8% | $0.35 | 1 |
| `medium` (default) | 86.6% | $0.84 | 5 |
| `high` | 88.4% | $1.38 | 5 |
| `xhigh` | 91.1% | $4.11 | 1 |

Moving from `high` to `xhigh` took the cost from $1.38 to $4.11 per attempt. The `low` and `xhigh` rows rest on one attempt per task, with 369 of 370 tasks scored after a setup-check failure.